Oliver designs the interface of a Windows app for remote cooking classes. He asks whether the picture can fill its tile completely or, for knife demonstrations, stay whole even if bars appear around it.

Four aspect ratio options are described in the Windows Video SDK example of the Zoom plugin for Claude (`anthropics/knowledge-work-plugins`). They govern how video fits its window. `ZoomVideoSDKVideoAspect_Original` letterboxes or pillarboxes in order to show the full video. `ZoomVideoSDKVideoAspect_FullFilled` fills the window and may crop, for full coverage. `ZoomVideoSDKVideoAspect_PanAndScan` applies a smart crop and is the balanced, recommended option. `ZoomVideoSDKVideoAspect_LetterBox` adds black bars to preserve the aspect.

For the knife demonstrations, showing the full video points to `Original`. The option is the second argument of `subscribeWithView`, called on a user's video canvas:

```cpp
canvas->subscribeWithView(
    hwnd,
    ZoomVideoSDKVideoAspect_Original,
    ZoomVideoSDKResolution_Auto
);
```